**Is `organization_id` optional when reading plugins with a Compliance Access Key?**

That depends on the key. `organization_id` is the query parameter that selects which linked organization a read call to the Admin API's Plugins API targets. If your Compliance Access Key has no organization of its own, the parameter is mandatory on every call. If the key is restricted to a single organization, that organization is the only one it can read. A key covering the parent organization and created in a linked organization can omit the parameter, in which case it reads the organization it was created in. The value is either a linked organization's UUID or its `org_`-prefixed ID. In all cases the Compliance API must be on and the key needs `read:compliance_org_data`.